**What wins in Security posture when a human sign-off and the automated check disagree on something like `sso_enabled`?**

Usually the sign-off, with one exception. `sso_enabled` is an automatic control in claude.ai Security posture, so its result normally comes from comparing the current value with the recommended value. An attestation, meaning a person's recorded statement about the control, can take the place of that check while it is in effect. An accepted risk on a control whose check fails counts as Passed, for instance.

The exception appears in the Compliance API response. When an automatic control is attested as Completed (`completed`) but its check fails, the response reports `failed`. With no attestation in effect, the result simply follows the check.